**Q: Each row in my Claude Code mod's pane has a delete button labeled `x`. Typing x should delete the row, shouldn't it? Also, where did the `✕` in the pane's border come from? I never drew it.**

Typing the letter won't press it. With `label: 'x'`, the `x` is only the text the `Button` displays, and a label is not a hotkey. To delete a row from the keyboard, the user presses Tab until that row's button has the focus and then presses Enter. One-key presses come from the separate `hotkey` prop.

The `✕` on the top border isn't part of your drawing. It is Claude Code's own mark for closing the pane.